`'type' => 'github_repository'` marks a session resource as a GitHub repository in Claude Managed Agents (beta). With the Anthropic PHP SDK, the entry goes into the `resources` argument of `$client->beta->sessions->create`, the call that starts a session from an existing agent and an environment. Three more keys complete it: `url` for the repository's address, `mount_path` for where it is mounted, and `authorization_token` for the GitHub token.

```php
$session = $client->beta->sessions->create(
    agent: $agent->id,
    environmentID: $environment->id,
    asyncTools: ['type' => 'enabled'],
    vaultIDs: [$vault->id],
    resources: [
        [
            'type' => 'github_repository',
            'url' => 'https://github.com/org/repo',
            'mount_path' => '/workspace/repo',
            'authorization_token' => 'ghp_your_github_token',
        ],
    ],
);
```